**Comparison: The Qualitative Research Problem and Quillit's Use of Claude**

Anthropic's case study on Quillit, a product that Civicom developed for qualitative market researchers, describes a problem and then the functions that Quillit built with Claude.

**The problem**

- Conducting in-depth interviews and focus groups takes researchers an immense amount of time, and so do transcribing, analyzing and reporting the data.
- Critical insights risk getting buried in transcripts and notes.

**Three of the functions Quillit built with Claude**

- *Summaries.* Claude summarizes interview transcripts, distilling key points from lengthy conversations.
- *Queries.* Researchers ask specific questions about their qualitative data.
- *Contextual citations.* Quillit generates precise references to transcripts and video recordings.

**How the two sides line up**

All three functions act on the material where insights can get lost. A summary draws the main points out of a transcript, a query lets the researcher ask about a particular matter, and a citation points back to the transcript or recording.

**The reported outcome**

The time saving that the case study quantifies concerns reporting. It states that Quillit with Claude reduced report writing time for clients by up to 80%, and one passage puts the reduction at over 80%. The case study calls time savings the most dramatic benefit since Quillit integrated Claude. The 80% figure in those statements refers to report writing time.